**Surely the API would reject a model upgrade if our workspace wasn't set up for that model, so a successful update means we're good?**

Not necessarily. In Claude Managed Agents (beta), the update can go through even when your workspace lacks the data retention that the new model requires. The problem appears later, when sessions call the model and report a `session.error` event.

Verify three things about the workspace before you touch the agent's `model` field: that it is able to use the new model, that its rate limits for that model are high enough for your traffic, and that it meets any data retention requirement the model has. A successful update response doesn't confirm the retention requirement.